**Q: My custom code-reviewer subagent won't start in Claude Code. It says something about "zero tools". What's going on?**

A subagent's definition can include a `tools` list that names what it may use. When none of the entries in that list matches a usable tool, Claude Code v2.1.208 and later declines to launch the subagent, because an agent with no tools couldn't act. You get a message like this one:

```text
Agent 'code-reviewer' would be spawned with zero tools — refusing. Its tools list resolved to nothing: unrecognized [Grpe]. Fix the agent's tools frontmatter or pass a different subagent_type.
```

The message ends with your two ways out: repair the `tools` frontmatter in the agent's definition, or pass another `subagent_type`. In this example, the only entry is a misspelling of `Grep`.